Anthropic's On-Call Kit warns, in its deploy-rollout triage reference, that "Automation will re-apply its template over your manual fix." When deployment automation manages a piece of config from a template, a hand-applied change lasts only until the next apply. The reference concludes that manual mitigation buys time and that only the template version is real, so the durable fix has to land in the template.